**Knowing which end user an agent acted for**

To trace an agent's GitHub activity back to one person, an application built on Claude Managed Agents needs the calls to use that person's credential and needs a link to its own user records. Storing the credential in a per-user container, and putting the internal user ID in that container's `metadata`, covers both. All of the agent's calls to the MCP (Model Context Protocol) service then pass through that credential. The container is called a vault, and a session receives it through the `vault_ids` parameter at creation.